Wiring up a tool that turns chess-club results into tournament bulletins, a developer needs an identifier for his request code. He remembers a setup question from yesterday but saved nothing from that screen.

The value is still there. His application had no approved user profile, and on Claude Platform he answered **No** to the Claude Console's question about end users with Enterprise Frontier Safeguards (EFS) selected. That answer created or selected the profile for the whole application. He opens the Console's **User profiles** page and copies the ID from it.

A profile that arrives by this route is marked as non-promptable, so that mark is what he should expect. The copied ID belongs in the `anthropic-user-profile-id` header, but having it doesn't mean approval: he still waits for Anthropic to approve the profile, and uses it only with the key and bucket that his company holds.